The QuickDesign CLI skill is split into one main file and three folders. SKILL.md holds the cardinal rules, the decision tree and navigation. `references/` contains model-agnostic concepts, `pipelines/` contains multi-step workflows such as `ugc-video.md`, the canonical multi-segment talking-avatar method, and `models/` contains one card per model with gotchas and prompt skeletons. Only the cardinal rules are meant to stay in Claude's active context at all times; for a specific request, Claude jumps straight to the relevant file.